Reading photos of menus and returning the dishes as structured outputs calls for two features from a Claude model, so two checks are needed. The Claude Models API reports vision at `capabilities.image_input.supported` and structured outputs at `capabilities.structured_outputs.supported`. Both flags are `true` for Claude Opus 4.8, model ID `claude-opus-4-8`. With the Anthropic Python SDK, where `capabilities` may be `None`, the test is:

```python
m = client.models.retrieve("claude-opus-4-8")
if caps := m.capabilities:
    fits = caps.image_input.supported and caps.structured_outputs.supported
```